A refusal from Anthropic is possible when an organization on Claude Platform on AWS tries to attach a customer-managed encryption key (CMEK) without meeting two organization-level requirements. One is having the Compliance API switched on. The other is Anthropic's approval of the organization for Access Transparency. Confirm both ahead of the work in AWS KMS, together with a third prerequisite at the same level, which is that CMEK has been turned on for the organization.